A Claude Desktop 3P app that still holds conversations normally but has stopped receiving new settings and stopped reporting usage analytics may be waiting for its user to sign in. The app goes on with the settings it already has, and both activities stay paused until the user signs in again, which the app requests the next time it launches. Under the Enterprise Admin Console, the cause is expiry of the Claude sign-in, which happens roughly monthly.